Jonas, a packaging specialist, is tidying a module in Anthropic's Python SDK. He would like to hide several imports so that only the type checker sees them. He also needs a typing feature that older Python releases lack, and he is about to branch on the interpreter's version.

The `CLAUDE.md` guide in anthropics/anthropic-sdk-python restricts both moves. An import goes under `TYPE_CHECKING`, or an annotation is quoted, only for a real import cycle or an optional dependency. His imports involve neither, so they stay as ordinary imports.

For the missing feature, the guide prefers `typing_extensions` backports to code gated on the Python version. Its reason is that a version gate is easy to miss when the floor moves, the floor being the minimum supported version, which is Python 3.10 for the v1 line. Jonas imports the backport from `typing_extensions` and drops the branch.